**Q: I'm labelling settings in a dashboard built on the Claude Compliance API. There seem to be entries for sharing artifacts with the whole org and for inviting outsiders. Same setting or different ones?**

They are two different settings, each with its own type in the `updates` array of `ClaudeOrganizationSettingsUpdated` activities from `GET /v1/compliance/activities`. A change to the artifact organization-wide sharing setting is logged as `artifact_organization_wide_sharing_enabled`. A change to the setting that allows email invitations to an artifact for people outside the organization is logged as `artifact_outside_organization_invites_enabled`.

Both types report boolean `previous_value` and `current_value` fields, which are optional and may be null. A third type, `artifact_parent_organization_invites_enabled`, covers email invitations for people in other organizations under the same parent organization, so give it its own label.